The clock for answering a Safety Case starts when the Case file arrives, and it runs for 7 calendar days. For Enterprise Frontier Safeguards (EFS) on Amazon Bedrock, that file, which lists transcripts flagged for possible misuse, shows up in the bucket under `review-cases/`. A platform that wants to be alerted when a new one appears uses a different method than on Claude Platform: S3 event notifications.